Global endpoint availability in Claude in Amazon Bedrock covers ten models. In the Fable family they are Claude Fable 5.1 and Claude Fable 5. The Opus models are Claude Opus 5.5, Claude Opus 5, Claude Opus 4.8, and Claude Opus 4.7. Claude Sonnet 5.5, Claude Sonnet 5, Claude Haiku 5.5, and Claude Haiku 4.5 complete the set. A global endpoint routes dynamically across all available regions.